**What "n/a — QuickBooks unavailable" means in a report**

A metric labeled "n/a — QuickBooks unavailable" means that QuickBooks came back empty, was in the middle of a sync, or returned an auth error while the report was being built. The rest of the report still gets completed from other data sources. There is no looping retry, and the owner is not asked to reconnect mid-report. Claude follows this procedure because it is the fallback written into the report-builder skill of Anthropic's small-business plugin.